Ingrid, a computer science student, turned on live output for her homework agent and now faces a flood of raw events. She only wants to follow what happens when the agent uses a tool and can't tell which events matter.

In the Claude Agent SDK with partial messages enabled (`include_partial_messages=True` in Python, `includePartialMessages: true` in TypeScript), three event types describe a streamed tool call:

- `content_block_start` signals that the tool begins.
- `content_block_delta` with delta type `input_json_delta` carries a chunk of the tool's JSON input.
- `content_block_stop` signals that the tool call is complete.

Text blocks use the same three event names, so Ingrid should check for a `tool_use` block at the start and for the `input_json_delta` delta type. On a cut-off stream, an open tool call gets no `content_block_stop`; if `message_stop` comes first, that call's input is incomplete.